**Which cloud-side privileges does Anthropic's account linking call for? AWS, GCP, Azure.**

Linking a cloud account in Anthropic's Verification Portal includes a short setup in the cloud itself, and an admin of that account runs it. The kind of admin differs by cloud:

| Cloud | Admin needed |
|---|---|
| AWS | An account admin |
| Google Cloud | A project owner |
| Microsoft Azure | A directory admin and a subscription owner |

Azure is the one that names two roles. The cloud admin is a separate requirement from your Anthropic role, and if the admin is someone other than you, you send them the setup commands.